**Code review: classifying MCP issuer registrations in Python**

This Python function summarizes `mcp_server_managed_auth_issuer_registered` activities taken from the Compliance API feed (`GET /v1/compliance/activities`). The activity records an administrator asking an MCP server's authorization server to trust an identity issuer for enterprise managed authorization (auto-connect).

```python
def trusted(activity):
    code = activity["result_code"]
    if code == "success":
        return True
    if code in ("access_denied", "authorization_server_unavailable"):
        return False
    raise ValueError(code)
```

**The refusal codes are incomplete.** Outcome "refused" has three codes: "access_denied" (the authorization server refused the request as not permitted), "issuer_in_use" (it reported that the issuer is already registered) and "authorization_server_rejected" (any other refusal).

**An unclear result is treated as a no.** "authorization_server_unavailable" belongs to outcome "unconfirmed". It covers an unreachable server, a late answer, a server error or an answer too long to read. The other codes for that outcome are "authorization_server_redirected" (a redirect, not followed), "authorization_server_invalid_response" (an answer that could not be understood) and "internal_error" (an error at Anthropic, leaving it unknown whether the request was sent). With "unconfirmed", the issuer may or may not be trusted, and the connected service behind the MCP server is the one to ask.

**Unknown codes crash the function.** New `result_code` values may be added over time, and an unrecognized one should be handled according to `outcome`.

```python
def registration_status(activity):
    outcome = activity["outcome"]
    if outcome == "success":
        return "accepted"
    if outcome == "refused":
        return "refused"
    return "unknown: ask the connected service"
```

The revision branches on `outcome`, where "success" means the issuer was accepted and pairs with the `result_code` "success". It needs no branch for "unspecified", which is never emitted.